**Handing a tunneled server over to an Owner**

An engineer who has deployed a Claude Enterprise MCP tunnel passes three things to an Owner: the connector URL, the authentication settings, and an OAuth client ID if there is one. With those, the Owner creates a custom connector (type **Web** when prompted), fills in URL, name and authentication, keeps **Tunnel OAuth configuration** switched off in the standard flow, and finishes with **Add**. The flow starts from the **Add** or **Add connector** button in claude.ai under **Organization settings > Connectors**.